`sandbox.allowNewRepositories` is `false` by default in Claude Code, and in that state a sandboxed `git clone` on macOS into a new folder in your working directory can fail with `Operation not permitted`. This configuration in user or managed settings allows the clone:

```json
{
  "sandbox": {
    "enabled": true,
    "allowNewRepositories": true
  }
}
```

The key requires v2.1.346 or later and weakens the sandbox. It covers new folders up to two levels deep, while paths that start with a dot stay blocked.